**Q: One of our engineers holds a role in the MCP project, and she may be moving to another company. Does our company keep her seat and fill it with someone else?**

Not under SEP-932, the Specification Enhancement Proposal of 2025-07-08 that set up governance for the Model Context Protocol (MCP). It explicitly tied membership to individuals rather than companies, so the role belongs to your engineer and not to her employer.

Three reasons were given for that design. Decisions should prioritize protocol integrity over corporate interests. No single organization should be able to capture the project. Continuity should hold when individuals change employers, which is the situation you describe. SEP-932 is a Final proposal kept as a historical record and does not reflect later changes.